**How can two PDF requests end up loading different amounts of Skill content? Something must decide what gets opened.**

The task decides. With Agent Skills on a supported model such as `claude-sonnet-5-5`, Claude opens a Skill's extra files only when the job calls for them.

Consider a custom `pdf-processing` Skill that bundles a form-filling guide, `FORMS.md`. When the user only wants text extracted, no form is involved, so `FORMS.md` stays unread.

A request to fill out a PDF form with the `pdf` Skill goes one step further. Claude reads the main instruction file with bash, finds its reference to the forms guide, and follows it:

```bash
cat /mnt/skills/pdf/SKILL.md
cat /mnt/skills/pdf/forms.md
```

The second read happens because filling a form needs that guide.